**When Claude cites a PDF, I assume I get character offsets like with text files. Right?**

You get page numbers. With the Claude API citations feature, character indices are the format for plain text documents, while citations of a PDF document refer to pages. Watch the numbering too: PDF page numbers are 1-indexed, so the first page is page 1, whereas character indices start from 0.

The PDF document type is the best fit for PDF files that have text content. The API extracts the text from the file and chunks it into sentences, the same chunking that plain text receives. What differs between the two types is how the citation reports the location of the cited passage.